**`Not loaded` messages in Claude Code before v2.1.346**

`Not loaded: your /ship`, `Not loaded: a custom /ship`, and `Not loaded: custom /ship, /steward` are messages that Claude Code printed in versions before v2.1.346. They appeared when a custom skill or command used a name reserved by the built-in `/ship` or `/steward` commands. For any of the three, rename the custom skill or command, then restart Claude Code.